Two applicants both show a 92 on Wendell's shortlist for his service company, and he wonders whether they are really equal.

They may not be, and the hiring-screener skill in Anthropic's Small Business plugin has an illustrative calculation showing why. A candidate scores 3 on weight 35, 3 on weight 25 and 2 on weight 20, with dashes (cannot assess) on weights 15 and 5:

```
35 × 3/3  = 35.0
25 × 3/3  = 25.0
20 × 2/3  = 13.3
                    73.3 points earned
Assessed weight     80  (100 less the 20 behind the two dashes)
Reported score      73.3 ÷ 80 = 92
```

The skill says always to show the assessed weight next to the score. A 92 on 80 assessed weight is a very different candidate from a 92 on 100, and the difference is exactly the questions worth asking them. Wendell should check that figure for both people.